**One custom tool on my Managed Agents agent issues refunds, and I want a person to sign off on each call. What do I set, and is there anything to upgrade?**

Give that tool the `always_ask` permission policy, under which you approve each call yourself. Permission policies for custom tools in Claude Managed Agents arrived on December 9, 2026. The alternative, `auto`, has the server check each call.

Your application still has a part to play: it must run only the calls that are allowed.

There is an upgrade if you use the `ant` CLI. From that date, API responses began showing `always_allow` on custom tools with no policy, which made it necessary to update `ant` before the next `ant apply`.